**How to run Claude Code's Haiku-class model in a different Amazon Bedrock region**

These steps assume Claude Code is already configured to use Amazon Bedrock. The angle-bracket values are placeholders.

1. **Authenticate.** If you use an Amazon Bedrock API key, put it in `AWS_BEARER_TOKEN_BEDROCK`.
2. **Pin a Haiku model.** Set `ANTHROPIC_DEFAULT_HAIKU_MODEL` to the model ID that the `haiku` alias should resolve to; Claude Code also uses it for background functionality. The deprecated `ANTHROPIC_SMALL_FAST_MODEL` satisfies the same requirement.
3. **Override the region.** Set `ANTHROPIC_SMALL_FAST_MODEL_AWS_REGION`.

```bash
export AWS_BEARER_TOKEN_BEDROCK="<bedrock-api-key>"
export ANTHROPIC_DEFAULT_HAIKU_MODEL="<haiku-model-id>"
export ANTHROPIC_SMALL_FAST_MODEL_AWS_REGION="<aws-region>"
claude
```

Step 2 can't be skipped on Amazon Bedrock. With no Haiku-class model named, Bedrock handles background tasks with the default Sonnet model or the primary model in the session region, and the region override has no effect. The region variable also works with Amazon Bedrock Mantle.

**Know which streaming timeout applies.** Claude Code has a 5-minute body idle timeout that aborts a streaming model response when no bytes arrive, and `API_FORCE_IDLE_TIMEOUT` overrides it. While that variable is unset, the timeout is active for all providers other than the direct Anthropic API, Claude Platform on AWS, and Amazon Bedrock with `CLAUDE_ENABLE_BYTE_WATCHDOG_BEDROCK=1` set. An Amazon Bedrock session without that flag therefore has the idle timeout on, and a session with the flag set to `1` does not.